**Q: I use Claude a lot for drafting proposals and making sense of research. With the discernment-nudge skill, which of those jobs should end with follow-up questions?**

Both can. Anthropic's discernment-nudge skill (anthropics/skills on GitHub) lists interpreting data or research on the user's behalf as a case for its 2-3 reflection questions. It also lists multi-step reasoning or analysis where an early assumption, if wrong, would change the conclusion. Drafts qualify when Claude produced a substantive artifact you will put to use, such as goals, a plan, a pitch, a proposal or an email, whose content rests on choices or assumptions about your situation. The exception is when you supplied the substance and Claude only reshaped or reformatted it. Then the skill's "user gave you the material" rule applies instead, and the questions are left off.